A CTO hears that her team wants to move their production agent to a newer model. She braces for a new budget request, a kickoff meeting and months of work.

According to Anthropic's forward deployed engineering (FDE) team, that scale of effort is avoidable under one condition. With the eval suite in place, a team can treat a model upgrade as a routine change rather than a project. The eval suite runs the agent against a golden dataset of real cases with known good outputs, grades the results, and reports a score.

The FDE team's playbook calls for regression evals on every change, model upgrades included. Her team would handle the new model like a prompt or tool change: review it, test it against the eval suite, and roll it out in stages. Her first question should be whether that suite exists and is current.